**Q: Non-promptable offering, running on Claude Platform on AWS, want to offer EFS. OK to create user profiles now?**

Not yet. For a non-promptable offering on a cloud platform, ask your account team which Enterprise Frontier Safeguards (EFS) requirements apply before you create any user profiles. Claude Platform on AWS counts as a cloud platform for this purpose, so your offering is covered by that instruction. The rules for non-promptable offerings on Claude Platform, such as letting one user profile marked as non-promptable cover most of your own customers (your end customers), are stated for Claude Platform. On a cloud platform, get the applicable requirements from your account team first and create the user profiles afterward.